Teardown of a custom driver for Claude's beta browser toolset happens in two ordered steps. Step one lets the base class finish, which keeps the browser from closing under a call in progress. Step two checks whether the backend (your wrapper around a library such as Playwright) is still open and closes it if so. Both go in an override of `close()`, starting with `await super.close()` in TypeScript or `super().close()` in Python.

```typescript
override async close(): Promise<void> {
  await super.close();
  if (!this.backend.closed) {
    await this.backend.close();
  }
}
```